Each morning a plant manager faces pages of alarms and shift write-ups and has to dig through them to find what needs attention. At TAMKO Building Products, a roofing shingle maker, Claude does that sorting. CEO David Humphreys told Anthropic that Claude reads TAMKO's process data together with the notes operators and technicians type up during each shift, works out which alarms actually matter, and gives each plant leader the top three issues every morning. He gave a second reliability example: Claude worked out how long each equipment component typically lasts before it fails. TAMKO had wanted that for years, and Humphreys said Claude produced it in about 24 hours, where outside help would have taken months.